**The `llm` grader file**

An `llm` grader in a Claude Code plugin eval asks a judge model to check a run against a rubric. Like every file under a case's `graders/` directory, it is one check applied after the run. Its frontmatter is `type: llm`, and its body states concrete PASS and FAIL conditions:

```markdown
---
type: llm
---

PASS if <what a correct response contains>.
FAIL if <what a wrong or missing response looks like>.
```

Judge calls are real model calls that count against your plan's usage or your API bill.